**`BetaManagedAgentsAgentMessageEventTypeAgentMessage` is gone from Go SDK v2**

`anthropic.BetaManagedAgentsAgentMessageEventTypeAgentMessage` was the only member of an enum type in the Claude Go SDK, used for the required `Type` of a beta Managed Agents agent message event. Go SDK v2, which uses Claude API version `2026-10-21`, removes such single-member enum types. Response code that compared against the constant now compares against the plain string:

```go
// Before
switch event.Type {
case string(anthropic.BetaManagedAgentsAgentMessageEventTypeAgentMessage):
}

// After
switch event.Type {
case "agent.message":
}
```

The JSON that the SDK reads is unchanged.